# Troubleshooting a staff rollout on Claude Team or Enterprise

**The organization has more paid seats than it purchased.**
Check how the newest members joined. Two routes can add a paid seat automatically for each new joiner once purchased seats are used up. One is the invite link, found under Organization settings > Organization and access. The other is organization discovery, which prompts staff on your email domain to join your organization when they sign up for Claude. Inviting by email from Organization settings > Members is the way to remain inside your count.

**There is no invite link to share.**
The default depends on the plan: the link starts on for Team and off for Enterprise. With SSO it isn't available at all.

**A colleague whose email is on a different domain can't be added.**
Only addresses on your allowed domains, the list of email domains permitted to join, can become members. Add the colleague's domain to that list in Organization settings first, and invite them afterward.

**Asking Claude "can I use Claude for this?" doesn't bring up the organization's rules.**
That answer comes from the AI use policy lookup skill in the Claude for Nonprofits plugin, which is installed by default for verified nonprofits. The plugin depends on two features being on for the organization: Skills, and Cowork, the mode where a person delegates an entire task and Claude carries it out across their files and connected tools. Confirm that both are on. Claude also has to know where the policy is, so on first use it asks, and the staff member either points to the document through a connector or drops it into the chat.